# Worked example: tracing a move from Team to Enterprise in the compliance activity feed

An administrator wants to know when the organization's subscription began and when its plan was upgraded. The Compliance API answers both through one filtered request:

```
GET /v1/compliance/activities?activity_types[]=subscription_started&activity_types[]=subscription_upgraded
```

Suppose the `data` array holds two items. The values are illustrative, and only the subscription-specific fields appear here.

```json
[
  {"type": "subscription_started", "plan_type": "team", "seat_count": 40, "billing_interval": null},
  {"type": "subscription_upgraded", "old_plan": "team", "new_plan": "enterprise"}
]
```

The first item, `subscription_started`, records the creation of a new subscription, which can be Team or Enterprise. Its `plan_type` shows which type was started, and `seat_count` says that 40 seats were purchased. The null `billing_interval` is valid, since all three fields are optional and nullable.

The second item, `subscription_upgraded`, records a plan upgrade. Reading `old_plan` and `new_plan` together gives the plan type before and after. Either one may be missing or null on a given record.

To learn who acted, when, and for which organization, the administrator turns to fields that subscription, trusted-device and MCP tunnel activities share. Each includes `actor`, which is one of 12 actor types, among them `UserActor`, `APIActor` and `UnauthenticatedUserActor`. The fields `created_at`, `id` and `type` are optional. The organization is given by `organization_id` and `organization_uuid`, both of which are optional and may be null, so the administrator's report needs a way to display a blank in those columns.